Code with Claude: Extended, the second event Anthropic added for independent developers and early-stage founders, was not to be livestreamed. Anthropic said instead that the sessions would be recorded and made publicly available after the event. The London edition, Code with Claude London: Extended, was dated 20 May 2026.